Claude Opus 5.5 can include several parts in a retirement analysis. One is a financial snapshot of income, savings, spending and estimated Social Security benefits. Another is a set of Monte Carlo results covering the estimated success rate, the median portfolio at key ages and the 10th-percentile downside. It can also name vulnerabilities such as sequence-of-returns risk, where a bear market early in retirement does far more damage than the same downturn later, and list the strategies with the largest modeled impact. The Monte Carlo figures shift meaningfully when the underlying assumptions change.